The `*` wildcard in Claude Code's `sandbox.network.allowedDomains` matches subdomains when it is written in the form `*.example.com`. Placed inside a name or at the end of one, as in `example.*`, the asterisk matches nothing. The blocklist for sandboxed commands, `sandbox.network.deniedDomains`, uses the same wildcard syntax. This entry pre-allows every npm subdomain for sandboxed commands:

```json
{
  "sandbox": {
    "network": {
      "allowedDomains": ["*.npmjs.org"]
    }
  }
}
```